**One instruction, two reply modes**

"While a call is running, send reports on finished calls with the messaging tool. When no call is running, reply in ordinary text." A system prompt instruction along these lines suits an application on the Claude Messages API that uses async tools and must display what Claude reports ahead of a `wait` call. The instruction needs a matching tool, present in `tools` from the first request just like the wait tool. A sample that isn't tied to one model is `send_to_user`.